LZ Virtual Mail, the Claude Marketplace listing for LegalZoom Virtual Mail, lets users act on postal mail from Claude as well as read it. Users can request that eligible items be opened and scanned, and they can archive, organize or securely shred eligible mail. The listing cautions that physical mail requests may require processing time, and that some features depend on the actions available for each mail item.